A clinic scheduler named Fenna made a shift-reminder artifact and installed it on her computer through Claude Desktop. She wants it to pop up notifications, but it never asks for them. Her office administrator looks for a settings change.

Two organization settings are involved, and the Compliance API (`GET /v1/compliance/activities`) reports each in the `updates` array of a `ClaudeOrganizationSettingsUpdated` activity. The type `artifact_install_as_app_enabled` records a change to the setting that lets members install artifacts as apps in Claude Desktop. The `ArtifactAppPermissionsEnabled` update, with type `artifact_app_permissions_enabled`, records a change to the setting that lets installed artifact apps ask members for desktop features, such as notifications and keyboard shortcuts.

Since Fenna's app is already installed, the second type is the one to look for. Both carry `previous_value` and `current_value` as optional, nullable booleans.